`"drop_block"` is the `prefix_mismatch_behavior` value that lets a request with an edited history succeed on Claude Fable 5.2 and Claude Mythos 5.2. Both models run the prefix check, which verifies that the conversation before a replayed thinking block is unchanged, on every account. In `"drop_block"` mode the Claude API drops the blocks that fail, with reason `prefix_binding_mismatch`. With `"error"`, or with the field unset, the same request is a 400.